# Practice Problems: Offering EFS to Customers

These problems concern companies setting up Enterprise Frontier Safeguards (EFS) for their customers on Claude Platform, where step 3 connects the company's bucket and step 4 creates the workspace that has EFS on.

**Problem 1.** A software vendor has chosen a path in which all of its customers hold their own key and bucket. Its admin has confirmed access in the Claude Console. Does the admin now connect a bucket?

*Answer.* No. On that path the vendor skips both step 3 and step 4.

**Problem 2.** A company received Anthropic's approval to offer EFS. A product manager concludes that both prerequisites are met and that the company's promptable offering is included. What is missing?

*Answer.* Two things. Not every approved company can offer EFS for a promptable offering, so that conclusion doesn't follow from approval. The second prerequisite is also open: the company must choose a path, which determines who holds the key and bucket.

**Problem 3.** An organization had EFS last year purely for the company's own use and no longer has it. The company has no Anthropic account team. Can it proceed without asking anyone?

*Answer.* No. Past own-use-only EFS counts the same as current own-use-only EFS, and either calls for confirmation that the company can offer EFS to customers. The account team normally gives it; without one, the company contacts the Anthropic sales team at claude.com/contact-sales.

**Problem 4.** A platform sends requests that carry user profile IDs and has no bucket able to receive Transcripts and Safety Cases. What does it lose?

*Answer.* It gets no Safety Cases for those requests. The bucket connected in step 3 must be able to receive both kinds of output, Transcripts being readable copies of prompts and responses.